**Q: How can I trace which version of a skill came from which in skill-creator's Improve mode?**

Follow the `parent` field in the `iterations` array of `history.json`, the file in which Anthropic's skill-creator plugin (`anthropics/claude-plugins-official`) tracks version progression. Each iteration records `version` (an identifier such as v0, v1, ...), `parent` (the version it was derived from), `expectation_pass_rate` (the pass rate from grading), `grading_result`, and `is_current_best` (whether it is the current best version).

In the schema's example, the baseline v0 has a `parent` of `null`, and v1 points back to v0:

```json
{
  "version": "v0",
  "parent": null,
  "expectation_pass_rate": 0.65,
  "grading_result": "baseline",
  "is_current_best": false
},
{
  "version": "v1",
  "parent": "v0",
  "expectation_pass_rate": 0.75,
  "grading_result": "won",
  "is_current_best": false
}
```

The example continues with v2, derived from v1, which has a pass rate of 0.85 and `is_current_best` set to `true`.